A team using Anthropic's commercial-legal plugin may want each NDA triage result to end with the same standing instruction, for example 'Forward this output and the NDA to your contracts manager.' That text is stored in the practice profile's `closing_action` setting. A team may also prefer that contract reviews proceed automatically, without first confirming which skills the contract is routed to. That choice is made by changing `confirm_routing: true` to false in the same file, which the cold-start-interview skill in the claude-for-legal repository writes.